**After an update, Claude Desktop won't load our managed config at all. One URL has a username and password in it, which always worked before. Is that related?**

Yes. Claude Desktop v1.32352.0 (2026-08-17) made a breaking change: managed-config URL settings began rejecting values that embed credentials, in the form `https://user:password@host…`. A configuration that relied on this fails to load until the credentials are removed.

Strip the username and password from the URL, then send authentication through `bootstrapHeaders` (an object of bootstrap request headers) or `bootstrapHeadersHelper` (a headers helper script). Note the version gap: those two keys are available from v1.32885.1 (2026-08-18), so devices need at least that release to use them. Their JSON form is:

```json
{
  "bootstrap": {
    "headers": "<object>",
    "headersHelper": "<string>"
  }
}
```